**Two values to handle with care in tagging code**

`allow_any_value` and the project ID each come with a rule for code that calls the Claude Admin API's beta project tag endpoints. A tag key's `allow_any_value` should not be stored from one run to the next, since an owner is free to switch it at any time. A project ID, the `{claude_project_id}` in `/projects/{claude_project_id}/tags`, is an opaque string to be sent unchanged.